Workspaces on Claude Platform on AWS are each bound to a single AWS region, and all AWS commercial regions are supported. SDK clients read a workspace's ID from `ANTHROPIC_AWS_WORKSPACE_ID` and its region from `AWS_REGION` automatically. Replace the sample values below with your own workspace ID and the region of that workspace:

```bash
export ANTHROPIC_AWS_WORKSPACE_ID='wrkspc_01AbCdEf23GhIj'
export AWS_REGION='us-west-2'
```